Avoiding a duplicate Claude Tag Bundle takes one check when a creation request times out or fails with a 5xx error: pause briefly, then list the organization's Bundles, and only after that repeat the request.

```
GET /v1/organizations/claude_tag/bundles
```

The check is needed because Anthropic's beta organization API lets two Bundles (resources holding Plugins, repository access, credentials and domains) have the same `display_name`. A repeated Create Bundle request therefore produces a second Bundle.